**Get Work Item: lifecycle fields**

The beta Get Work Item endpoint of the Claude API (`GET /v1/environments/{environment_id}/work/{work_id}`) returns one work item from a self-hosted environment. Its example response includes six lifecycle fields, shown here with their placeholder values and without the rest of the object:

```json
{
  "acknowledged_at": "acknowledged_at",
  "created_at": "created_at",
  "latest_heartbeat_at": "latest_heartbeat_at",
  "started_at": "started_at",
  "stop_requested_at": "stop_requested_at",
  "stopped_at": "stopped_at"
}
```